**Why a plugin's details appear as sections or as tabs**

An Owner of a Claude Team or Enterprise organization may see a plugin's or skill's details laid out on tabs, or may see them in sections with names like **Version history** and **Connectors & tools**. The information is identical in both cases; only the starting point in **Organization settings** differs. Tabs mean the item's page was opened from the **Plugins** page, and sections mean it was opened from the **Inventory** tab of **Plugins & skills**.